A wedding photographer juggles texts from couples, sends preview images, and keeps a group chat going with each couple and their planner. He wants an AI agent that can keep up with all of it without flattening everything into single messages.

The messaging capability of AgentPhone, a connector in the Claude marketplace, sends and receives messages with threads, replies, media and group chats, which matches how he works. Its listed tools for this include:

```
send_message
get_messages
get_conversation
list_conversations
```

With these, an agent could find the right thread with `list_conversations`, read it with `get_conversation` or `get_messages`, and answer with `send_message`.